**Getting back to a conversation after its session was deleted**

Dmitri returns from a long leave and needs the reasoning behind a database migration that he worked through with Claude on a remote server. The session is no longer in his app.

His administrator had set `codeSessionRetentionIncludeSshAndWsl` to `true`, so Claude Desktop on third-party (3P) deleted the idle SSH Code session. The app can't restore that session. Claude Code's own transcript, however, may still be on the host, because this deletion leaves the host's files alone. Where resuming a saved session is available, Dmitri can start a new session from that transcript, and the app copies the conversation back to his device.

This depends on the transcript still existing. If the SSH host, or the WSL distribution for a WSL session, no longer has it, the conversation is gone.